**How do I get the Claude apps gateway to pass telemetry on to our OpenTelemetry collector?**

List each collector under `telemetry.forward_to` in `gateway.yaml`, the file that configures the Claude apps gateway. An entry takes a `url`, optional `headers`, and optional switches for the `metrics`, `logs`, and `traces` signals:

```yaml
telemetry:
  forward_to:
    - url: https://otel-collector.internal.example.com
      headers:
        Authorization: ${OTLP_TOKEN}
      metrics: true
      logs: false
      traces: false
    - url: https://otlp.vendor.example.com
      headers:
        api-key: ${VENDOR_API_KEY}
```

Leave the signal path, such as `/v1/metrics`, off each URL, because the gateway appends it for you. The second entry sets no switches, so it gets the default of metrics only. References like `${OTLP_TOKEN}` resolve to environment variables when the gateway boots, which keeps the token itself out of the file.